Getting Claude's reply as one string from the Messages API in the `anthropic` Python SDK 1.x means filtering `message.content` to its text blocks and concatenating them. Code ported from Text Completions uses this expression wherever it formerly read `completion.completion`, since 1.x no longer includes `client.completions.create()`.

```python
message = client.messages.create(
    model="claude-opus-5-6",
    max_tokens=256,
    messages=[{"role": "user", "content": "Why is the sky blue?"}],
)
text = "".join(b.text for b in message.content if b.type == "text")
```